`claude_code_review_repository_added` is an activity type in the Compliance API activity feed of the Claude API, which is read with `GET /v1/compliance/activities`. It records that a repository was added to the org-level Claude Code Review configuration. Besides the actor, the activity carries four string fields: `config_id`, the ID of the repository configuration; `repo_name`, the repository's name; `repo_owner`, the GitHub organization or user that owns the repository; and `trigger_mode`, which says when code review is triggered.